Attaching a customer-managed key to a workspace, or enabling Enterprise Frontier Safeguards (beta) for it, has a side effect on Claude Platform, Claude Models on Google Cloud (Anthropic managed), and Claude Platform on AWS. On the first two, turning off Anthropic Human Review for the workspace has the same effect. In each case that single workspace gets Access Transparency, the record of Anthropic personnel access to covered data.